A school librarian running an information session expects a tough question from families: apart from catching crisis messages, what keeps a classroom chatbot on task and keeps children aware that it can be wrong?

For MagicSchool, the K-12 AI platform, Senior Product Manager Keanon O'Keefe listed the safeguards beyond the moderation layer in a Q&A with Anthropic. Students see regular in-chat reminders of the AI's role and its potential inaccuracy, along with prompts to take a break. Each tool has structured prompting around it, separate from the moderation layer, that enforces boundaries and task focus. An auto-eval pipeline, meaning an automated evaluation process, flags issues that arise from model and usage drift, that is, changes over time in the model or in how it is used. MagicSchool also tests regularly against real and edge-case scenarios.